**Q: I've closed books for fifteen years. After the entries and recs are done, what commands does Claude's Finance plugin give me for the P&L, for explaining variances and for SOX work?**

The Finance plugin for Claude has a command for each of the three:

```
/income-statement
/variance-analysis
/sox-testing
```

`/income-statement` generates income statements with period-over-period comparison. `/variance-analysis` decomposes variances into their drivers and includes waterfall analysis. `/sox-testing` creates testing workpapers for SOX (Sarbanes-Oxley) compliance. The plugin's listing says that all outputs should be reviewed by qualified financial professionals before use in reporting or filings, and that applies to the statements, the variance breakdowns and the workpapers alike.